The Contact Center iOS preflight runbook in the partner-built Zoom plugin (anthropics/knowledge-work-plugins) carries a warning about version drift: "SDK/API names can drift by version; validate current names against docs/raw-docs before release." It pairs that with a second check tied to upgrades, telling developers to re-check the release notes for methods that have been renamed or deprecated. The raw docs it points to sit in folders such as `raw-docs/developers.zoom.us/docs/contact-center/ios/`.